Enrichment in the lead-triage skill of Anthropic's small-business plugin means looking up company data from a lead's email domain through Apollo or Clay, and it is metered: each row spends credits. The skill tells Claude to say the count and ask once, for example: "32 leads have no company on file. Enriching them from their email domains costs roughly 32 credits in Clay. Go ahead?" Enrichment runs only on a yes for that run. On a no, or without a lead-data connector, the flat-score ladder applies, a fallback ordering by CRM fields instead of composite score.